On Friday afternoon, an engineer at a ferry operator plans to replace the connection secret for four hand-provisioned hosts that carry Claude's calls to a timetable MCP server. She would click the button now and update the machines next week.

That gap is risky. These hosts run an MCP tunnel on Claude Platform (research preview) under Docker Compose. Without programmatic access, rotation is done with **Rotate token** on the tunnel detail page in the Claude Console, and the click invalidates the current token immediately. If cloudflared, the container that connects using `TUNNEL_TOKEN`, restarts on a host not yet updated, through a crash or a reboot, that host cannot reconnect.

Right after clicking, she should set the new value and restart cloudflared on every host, from inside `mcp-tunnel/`:

```bash
export TUNNEL_TOKEN='eyJ...'
docker compose up -d cloudflared
```